A research manager is reviewing the middle of a deal slide. One featured startup has no logo available, and one of the headlines is bad news. She wants to know how both should look.

The Key Takeaways section in the S&P Global plugin's funding-digest skill holds 3–5 one-line takeaways, left-aligned and spaced with room to breathe. Each line begins with the relevant company logo, kept small at about 0.35" tall. When no logo is available, a gray circle with the company initial in white takes its place. The skill specifies that the circle is not colored.

A down-round or negative takeaway may carry a small red dot as a prefix, and otherwise the takeaways use no color. Valuation context is included where available, in wording such as "at a $5B post-money valuation".